**Q: We haven't filed yet. What will the claude-for-legal claim chart skill look for in our draft complaint?**

At the pre-filing or pleadings phase, the `/claim-chart` skill from Anthropic's claude-for-legal Litigation Counsel plugin directs Claude to test whether the complaint alleges each element of the claim with plausibility. The two cases it names for that standard are *Ashcroft v. Iqbal*, 556 U.S. 662 (2009) and *Bell Atl. Corp. v. Twombly*, 550 U.S. 544 (2007). It also singles out one kind of allegation as exposed: any element pleaded on information and belief without factual support is, in the skill's words, "a 12(b)(6) target," meaning a likely subject of a motion to dismiss. The resulting chart is a draft for attorney review.